**Q: We have a person answer some requests from agent threads, and that can take a while. If the request came from a workflow run's thread in Claude Managed Agents, will the thread always still be there when the person responds?**

No. In Managed Agents (beta), the server archives each thread of a dynamic workflow run no later than the run's end. It can do so earlier, as soon as the thread returns its result or the run finishes with it. If the thread is still running or waiting on your client at that moment, the server stops it first, and a call from it that still waits on you is void. Watch for `session.thread_status_terminated` on the primary stream and remove that thread's pending requests from the person's queue.